**Newer Claude models hallucinate less, right? So do I need anything extra for a codebase Q&A bot?**

Claude's latest models are less prone to hallucinations and give more accurate answers grounded in the code. Anthropic's prompting guidance for current models, including Claude 4.6 and later models and Claude Haiku 4.5, still offers a prompt that minimizes hallucinations further in agentic coding by having Claude read before it answers:

```text
<investigate_before_answering>
Never speculate about code you have not opened. If the user references a specific file,
you MUST read the file before answering. Make sure to investigate and read relevant
files BEFORE answering questions about the codebase. Never make any claims about code
before investigating unless you are certain of the correct answer - give grounded and
hallucination-free answers.
</investigate_before_answering>
```

It covers unopened code, files the user names, and other relevant files.